**Q: My MCP prompt has a language argument and a framework argument. The user picked python already and is now typing "fla". How do I let the server know about the first choice?**

Pass it in `context.arguments`, which holds previously resolved variables, while `argument` carries the one being typed. In the Model Context Protocol (MCP) schema version 2026-07-28, the `completion/complete` params for a prompt named `code_review` look like this, including the required `_meta`:

```json
{
  "_meta": {
    "io.modelcontextprotocol/protocolVersion": "2026-07-28",
    "io.modelcontextprotocol/clientInfo": {
      "name": "ExampleClient",
      "version": "1.0.0"
    },
    "io.modelcontextprotocol/clientCapabilities": {}
  },
  "ref": { "type": "ref/prompt", "name": "code_review" },
  "argument": { "name": "framework", "value": "fla" },
  "context": { "arguments": { "language": "python" } }
}
```

The server matches `fla` for `framework` and also sees that `language` is `python`.